**Questions and answers: limits, guards and access in Claude Code 2.1.33 to 2.1.41**

These answers cover changes to Claude Code, Anthropic's agentic coding tool for the terminal.

*What did version 2.1.38 do about command smuggling?*
It improved the parsing of heredoc delimiters, with the stated purpose of preventing command smuggling.

*Can the skills directory be written to in sandbox mode?*
Version 2.1.38 blocked writes to the `.claude/skills` directory in sandbox mode.

*Is there a way to limit which sub-agents can be spawned?*
Yes. Since 2.1.33, the `Task(agent_type)` syntax in an agent's "tools" frontmatter restricts which sub-agents can be spawned.

*Which hook events serve multi-agent workflows?*
Version 2.1.33 added two of them, named `TeammateIdle` and `TaskCompleted`.

*What changed about starting Claude Code from within a Claude Code session?*
Version 2.1.41 added a guard against launching Claude Code inside another Claude Code session.

*Which command-line subcommands handle authentication?*
Three were added in 2.1.41: `claude auth login`, `claude auth status` and `claude auth logout`.

*Is there a native build for Windows on ARM?*
Native binary support for Windows ARM64, identified as win32-arm64, was also part of 2.1.41.